**We don't learn a customer's country until weeks after signup. Send a dummy value now and null it out if we never find out?**

Leave the field out instead. On a Claude API user profile, the record for one end customer, a value in `external_user_details` can be replaced later but can't be cleared. A placeholder in `country` would stay until you had a real value to replace it with, and if you never learned the country you couldn't remove it. The same holds for the other fields in `external_user_details`, such as `entity_type` and `onboarded_at`: when you don't know a value, omit it.